A nurse who follows the markets after his shifts keeps a trading rule in his head and wonders what he would need to say to get it tested properly. With the TextToQuant plugin for Claude, he describes the strategy in words: the asset, the timeframe, the entry and exit rules, and the stops and targets at which a trade closes. TextToQuant then works in three steps. It parses his description into exact rules, it runs the backtest, which is a test of those rules on real market data, and it returns a graded report. His part is to put those details into a plain English description; turning them into exact rules is the plugin's job.